Allowlisting Anthropic's IP addresses is one way to use a privately networked remote MCP (Model Context Protocol) server as a custom connector in Claude. The organization adds Anthropic's current IP ranges to its firewall's allowlist, which lets inbound connections from Claude reach the server. The step is needed because Claude connects from Anthropic's cloud infrastructure, and a firewall that blocks those addresses keeps the connector from working.